**How many tokens does Curative's agent use per provider contract, and does the cost affect which providers it goes after?**

Anthropic's November 10, 2026 article put the figure at about 20 million tokens for each contract completed by Gwen, the contracting agent at the health insurer Curative. That was roughly a tenth of the original cost.

The efficiency does shape strategy. It enables one of Curative's core approaches, which is signing smaller providers that larger networks have often overlooked. CEO Fred Turner said: "The agent will happily give you the same level of attention whether you are a large hospital system or if you're a solo provider."